Finding the Setting on a Phone

Diego coaches a youth soccer team and spends weekends on the sideline with parents crowded around him. He sometimes opens Claude's Personal Finance feature on his phone between matches and would rather the parents beside him not see his account totals. He looked for a 3 dots menu, as on his computer, and wondered where the option lived on mobile.

The feature he wants is privacy mode, which hides balances in Personal Finance (a beta feature). On iPhone or Android, it is turned on through settings rather than the 3 dots menu used on the web and desktop. Diego opens Personal Finance, goes to Settings, and selects Privacy mode. The path is Personal Finance > Settings > Privacy mode, and it is the same on both kinds of phone. Chats are not hidden by this setting.